`ant apply` and `ant beta:agents create` differ in who keeps track of Claude Managed Agents IDs. With `ant apply`, Anthropic's `ant` CLI records each ID in `claude-lock.json` under `resources`, where the key is the file's path exactly as the plan prints it. With one-off provisioning through `ant beta:agents create <<'YAML'` and `ant beta:agents update --agent-id ... --version N`, the developer tracks the IDs.

```sh
AGENT_ID=$(jq -r '.resources["./agents/summarizer.md"].id' claude-lock.json)
```